**`error_description` points to the fix for `unauthorized_client`**

`error_description` on an `unauthorized_client` refusal from the linked billing code exchange (Claude Platform OAuth, beta) indicates which app setting to repair in the Claude Console. The text `the client is not registered for this grant` means the app lacks an operator service account, so choose one. Text naming a workspace problem means the default workspace needs attention: it must be set, must not be archived, and must have the operator service account as a member. The built-in workspace named **Default** is an example of one to choose.